**Some project IDs in our spend export begin with `chan_` and others with `claude_proj_`. Can one lookup translate both into readable titles?**

No, each prefix has its own endpoint. Usage and Cost Analytics API reports grouped by project (a beta feature for Claude Enterprise organizations with access to project tags) identify claude.ai projects only by ID. The names come from the Claude Enterprise Analytics API:

| ID prefix | Endpoint to call |
| --- | --- |
| `claude_proj_` | Get Chat Project Usage |
| `chan_` (the new projects experience) | Get Project Usage |

Sort your IDs by prefix and call the endpoint that fits each group. You don't need another credential, because both calls use the same Analytics API key that requested the report. Either endpoint can leave a project without a name.